Very large transcripts from sessions run on users' machines are the case where the Compliance API might answer 429 because the server is busy. A page requested through `GET /v1/compliance/apps/sessions/local/{session_id}/messages` can fail this way whichever `order` value the request carries. Handling for the condition belongs on that endpoint alone, since every other Compliance API endpoint is free of it. The response identifies itself with the error code `transcript_read_server_busy` in `error.details.error_code`, and it is not a limit on your organization.